**Deleting a Claude Code cloud session**

Session deletion is available for individual Claude Code cloud sessions, and a user can perform it at any time. Deleting a cloud session removes that session's event data, and the removal is permanent. The action works on individual sessions, so the user chooses which cloud session to delete and the event data removed is the data belonging to that session.